**Q: Am I right that the product-legal feature risk assessment sticks to a handful of risks instead of listing everything imaginable?**

Yes. The `feature-risk-assessment` skill in Anthropic's claude-for-legal repository tells Claude to "aim for 2-5, not 15" distinct risks. Each risk gets a numbered heading with a short name and then seven fields:

```markdown
### Risk [N]: [Short name]

**Scenario:**
**Who gets hurt:**
**How likely:**
**How bad if it happens:**
**Existing mitigations:**
**Gap:**
**Residual risk:**
```

Existing mitigations covers what already reduces the likelihood or impact, and Gap covers what is missing, if anything. The last field, Residual risk, looks at what is left after the existing mitigations and says whether that is acceptable or needs more.